**Q: My impression is that most of the work CircleCI's Chunk agent does starts on its own when something fails. Correct?**

That matches what Anthropic's CircleCI case study reported. More than 4 in 5 tasks for Chunk, CircleCI's Claude-powered maintenance agent, triggered automatically at the point of failure, without a human needing to step in. The case study also reported that the rate at which Chunk converted tasks into completed pull requests had more than doubled since launch. It reads that increase as a sign that Chunk was getting better at knowing when it had enough confidence to propose a fix.